An engineer working on streaming code in Anthropic's Rust SDK has handled every kind of data she knows about and must decide what happens when something unfamiliar arrives. Returning an error feels strict and safe. The anthropic-sdk-rust CLAUDE.md says otherwise: a client library never fails on data its version doesn't recognize. The API adds enum members, union variants and fields, and a new one has to flow through the user's process.

She should handle the cases she knows and pass the rest through untouched. This matters above all in streaming and middleware code, where a failure tears down the caller's response. The file names one exception. A permission or security decision treats an unrecognized value as a denial.